To deliver a file's text as added context or data inside the tool result itself, a Model Context Protocol (MCP) server on version 2026-07-28 MAY nest the URI, MIME type and text in a `resource` object, choosing a suitable URI scheme. Servers that do so SHOULD also implement the `resources` capability. An item of this kind is an embedded resource, and its `type` value is `"resource"`.

```json
{
  "content": [
    {
      "type": "resource",
      "resource": {
        "uri": "file:///project/src/main.rs",
        "mimeType": "text/x-rust",
        "text": "..."
      }
    }
  ]
}
```